**We just expanded our app to a second region on Claude Platform on AWS. Does the nightly spend job need changes?**

It does, if the job makes a single Usage and Cost Analytics request. On Claude Platform on AWS, each request returns data for the workspaces of one region only, so the existing call would miss the workspaces in the new region.

List every region your code uses, send one query per region, and add the totals together. An application in two regions needs two reads, and one in three regions needs three. This applies to token reads from `/v1/organizations/analytics/usage` and to cost reads from `/v1/organizations/analytics/cost`.